**I'm new to the Compliance API. How would I find out when single sign-on was switched on or off for our organization?**

Filter the activity feed for the `org_sso_toggled` type, which is recorded when an organization's SSO is toggled on or off:

```
GET /v1/compliance/activities?activity_types[]=org_sso_toggled
```

Each of these activities has a boolean `enabled` field. It describes the situation after the change: `true` means SSO login is enforced, and `false` means it isn't. A page of results can hold fewer than `limit` activities while `has_more` is `true`, so continue paging until `has_more` is `false` to see the full history.